A developer of a fitness coaching app has a Go tool that fetches a member's workout log. He has set `AllowedCallers: []string{"code_execution_20260120"}` on it so that executed code can call it, and he declared `CodeExecutionTool20260120Param` beside it. Now he is writing the response loop and can't tell which block type signals that his function has to run.

With programmatic tool calling on the Claude API, a pending call to a developer's tool comes back as a `ToolUseBlock`. In the Anthropic Go SDK he finds it with a type switch:

```go
for _, block := range response.Content {
    switch block.AsAny().(type) {
    case anthropic.ToolUseBlock:
        // pending call: run the workout log lookup
    }
}
```

After running the function, he sends the next request with the container id and a user message holding only `tool_result` blocks. The feature needs no beta header.